Before booking a room, a developer-relations organiser needs to tell attendees what they will have built at each stage of an afternoon spent on agents.

The Ship Your First Managed Agent workshop from Anthropic's anthropics/cwc-workshops repository has four parts on Claude Managed Agents, each with a visible result. A "page" here is an on-call alert.

1. One agent with a runbook skill and custom tools. It finds the root cause of one page.
2. Multiagent: an incident commander plus an investigator per page. Three threads work in parallel.
3. Memory stores for team history and the agent's own notebook. The agent recognises patterns and follows team conventions.
4. File output in the form of a postmortem PDF, which shows up as a download button in the dashboard.